Under standard tool use on the Claude API, the count of round trips equals the count of sequential tool calls. In each round trip Claude calls a tool, the result enters Claude's context, and Claude reasons about it before calling the next tool. Read profile, then look up orders, then check inventory: that chain takes three round trips, and each one adds latency and tokens.